Andy Fang, co-founder and CTO of DoorDash, said in Anthropic's Office Hours interview with Boris Cherny that he has multiple repositories set up and tries to keep a couple of Claude Code sessions going at a time. When he wants multiple sessions on a single repository, he uses a git worktree, which is an additional working directory attached to the same repository. He said this lets him code in the repo without conflicts.